**Q: I've wrapped plenty of cloud APIs before, and my guess is that Anthropic's `mcp-server-dev` plugin steers that kind of project toward a remote server rather than a local one. Correct?**

Correct. For anything that wraps a cloud API, the default recommendation of `build-mcp-server`, the entry skill of the `mcp-server-dev` plugin, is a remote streamable-HTTP server. The skill scaffolds that server inline, without handing off to another skill. It is a default rather than the only outcome: `build-mcp-server` has four possible paths, the others being an MCP app, an MCPB bundle and a local stdio prototype, and it chooses among them after asking about your use case.